# Troubleshooting: `--settings` errors with `claude remote-control`

Claude Code's Remote Control server, started with `claude remote-control`, accepts a settings file through `--settings`. Three different messages involve that option, and each has its own fix.

**Symptom: the error says `--settings` before `remote-control` is not carried over.**
The flag was typed ahead of the verb, as in `claude --settings ./rc-settings.json remote-control`. Remove it from there and pass it afterward:

```bash
claude remote-control --settings ./rc-settings.json
```

The options that Remote Control itself accepts after the verb are listed by `claude remote-control --help`.

**Symptom: the server won't start and blames the file.**

```text
Error: Remote Control did not start, because sessions would skip part or all of the --settings file ./rc-settings.json: Invalid or malformed JSON
```

Something is wrong with the file's contents, and the message names the problem. Fix it, then run your `claude remote-control` command again.

**Symptom: the server started, but a session fails later.**

```text
Session failed: Error: The settings file /path/to/settings.json has changed since Remote Control started, so this session did not start. Restart `claude remote-control` to use it as it is now.
```

This line appears in the terminal running the server. The file no longer matches what it held at startup, and sessions won't start from the current version. Choose a fix according to which settings you want:

- For the new contents, stop `claude remote-control` and run the same command again.
- For the settings the server started with, put the file's contents back as they were. If `claude remote-control` has exited, run the command again as well.